**Will changing projects or organizations drop Claude's thinking?**

Replaying Claude Haiku 5.5 thinking blocks outside the producing or a linked account gets them dropped, unbilled and without failing the request. Which move crosses that line depends on where you call Claude. With Claude Models on Google Cloud (Google managed), it's a different Google Cloud project. With Amazon Bedrock, it's a different AWS account. With Microsoft Foundry, Claude Models on Google Cloud (Anthropic managed), Claude Platform on AWS, or the Claude API, it's a different organization. Each of these units is what preserved thinking calls your account.